# Structure and pixels: two views of a webpage

A webpage can be described as an image or as a set of elements. Claude's browser use tool supports both descriptions. On the structural side Claude has the accessibility tree, elements, forms, and tabs. On the visual side it has screenshots and viewport coordinates.

The toolset's member tools, the individual actions Claude can call, reflect this pairing. The default set of 27 includes `read_page` and `screenshot` for looking at a page, along with `navigate` and `left_click` for moving and acting. Enabling the optional members brings four more.

The structural view is easiest to see in a `read_page` result, which your application returns as a text block:

```text
link "Documentation" [ref_1]
link "Getting started" [ref_2]
textbox "Search docs" [ref_3]
button "Search" [ref_4]
link "Pricing" [ref_5]
```

The bracketed label on each line is a reference to that element. Once the list is in the conversation, the next turn can click `ref_2` to open the getting-started page, and no screenshot is needed to find the link first.

The computer use tool offers only the visual route, working through screenshots and coordinates alone. Its place is a task that requires a whole desktop. Browser use is the fit when the work stays within webpages and means acting on them, or when the pages build their content with JavaScript. Filling in a site's search box is browser work, while a job that also needs desktop applications belongs to computer use.